**Q: We're new to this and mostly care about builds. If I add the Runway (runway.team) connector to Claude, what does it have for builds, buckets and downloading files from CI?**

Interacting with builds and buckets in Build Distro is one of the things the Runway (runway.team) connector for Claude lets agents do. Its build and bucket tools include:

```
create_build_bucket
get_build_bucket
get_bucket_build
delete_build
get_custom_ci_build_artifact_download
get_custom_ci_build_additional_file_download
```

Note that `get_build_bucket` and `get_bucket_build` are separate tools with the same words in a different order. For the CI part of your question, look at the two names that start with `get_custom_ci_build`: one ends in `artifact_download` and the other in `additional_file_download`.